The Zoom plugin's Meeting SDK web reference lists three implementation approaches for the Zoom Meeting SDK for Web. Components uses React + TypeScript + Vite on port 3000 with Component View (embeddable UI components) and is best for modern, flexible integration. Local uses React + Webpack + NPM on port 9999 with Client View (the full-page Zoom meeting) and is best for a traditional npm-based setup. CDN uses vanilla JS + CDN on port 9999, also with Client View, and is the simple option with no build tools.